Ahmed's ticket asks him to script four operations on a kind of key record in his company's Claude Platform organization: add, read, edit and enumerate. He opened `client.beta.organization.apiKeys` first, but the paths in his ticket end in `external_keys`.

Organization external keys have their own beta group in the Anthropic TypeScript SDK, `client.beta.organization.externalKeys`. Adding is `create({ ...params })`, a POST to /v1/organizations/external_keys. Reading is `retrieve(externalKeyID)`, a GET to /v1/organizations/external_keys/{external_key_id} that takes the ID alone. Editing is `update(externalKeyID, { ...params })`, a POST to that same ID path. These three return a `BetaExternalKey`. Enumerating is `list({ ...params })`, a GET to /v1/organizations/external_keys that returns a `BetaExternalKeysPageCursor`.

```ts
// client: the SDK client; params: each call's request parameters
const created = await client.beta.organization.externalKeys.create({ ...params });
const key = await client.beta.organization.externalKeys.retrieve(externalKeyID);
const updated = await client.beta.organization.externalKeys.update(externalKeyID, { ...params });
const keys = await client.beta.organization.externalKeys.list({ ...params });
```